Two questions come up when reviewing the Claude models that an application depends on: has any of them been deprecated, and what should take its place? Anthropic answers both together, publishing every API deprecation with recommended replacements, since it regularly retires older models. Developers on Claude Platform, including users of Claude Models on Google Cloud (Anthropic managed), find this on the Model deprecations page at https://platform.claude.com/docs/en/about-claude/model-deprecations.